**Fields of a `fallbacks` entry, and its `max_tokens`**

A `fallbacks` entry in the beta Claude Messages API describes one substitute model to try when the requested model declines for policy reasons. It has a `model` and four optional per-attempt fields: `max_tokens`, `output_config`, `speed` and `thinking`. The entry's `max_tokens` takes the place of the request's `max_tokens` for that attempt. If it is left out or set to `null`, the attempt uses the request's `max_tokens`.

```json
{
  "max_tokens": 1024,
  "fallbacks": [
    {"model": "<substitute model>", "max_tokens": 2048}
  ]
}
```